**`text` and `thinking` blocks for Claude Sonnet 5.5's working notes**

The `text` block and the progress-update `thinking` block both carry notes that Claude Sonnet 5.5 writes for the user between tool calls, covering what it just found and what it will do next. Length decides the type: a remark of a sentence or two stays `text`, and anything longer becomes a progress-update `thinking` block. With `thinking.display` left at its default, that block arrives with empty text. Clients that draw only `text` blocks can therefore appear silent through a long agentic turn, a problem mainly for chat interfaces and other products where users watch in real time.